**Reading a message that Anthropic flagged for review**

When Anthropic flags a message for your organization to review, you can fetch that message, with both its request and its response, through the Claude API. Put the message's ID at the end of the path `/v1/compliance/review/items/` and send a GET request. This beta Compliance API operation is named Get Review Item, and its full form is `GET /v1/compliance/review/items/{item_id}`. Each call retrieves a single flagged message.